**Q: Quick sanity check on my dashboard code: when a setting isn't in the `settings` list from the Compliance API, I default it to false and show "disabled". Fine?**

That default will mislead your readers. The Compliance API's effective organization settings response leaves out any setting that the organization's administrators cannot change. This happens for one of two reasons: Anthropic policy controls the setting, or the setting is not available to that organization. The set of rows therefore varies from one organization to another.

An absent row means "not controllable by this organization's administrators". It does not mean "off". Give your dashboard a third state for that case, and show "disabled" only when a `boolean` row such as `content_redaction_enabled` is present with a `value` of `false`.